**Design note: session lifecycle for a code-fixing bot on Claude Managed Agents**

This Python service asks an agent to repair code in a GitHub repository and push the result. It relies on GitHub access in Claude Managed Agents, which is in beta. A session here means one agent running in a sandbox with the repository mounted.

*Dispatching work.* Jobs reach the agent as `user.message` events containing plain text. The agent has the GitHub MCP server available for branching, committing and pushing.

```python
client.beta.sessions.events.send(
    session.id,
    events=[
        {
            "type": "user.message",
            "content": [
                {
                    "type": "text",
                    "text": "Fix the type error in src/utils.ts, commit it to a new branch, and push it.",
                },
            ],
        },
    ],
)
```

*Choosing session boundaries.* A repository remains attached until its session ends, and the mounted set cannot be swapped. The service therefore starts a fresh session whenever a job targets different repositories. GitHub repositories are cached, so later sessions on a previously used repository start faster.

*What persists.* Sessions hold state, and transcripts, including messages like the one above, are kept until someone deletes them. Zero data retention (ZDR) does not cover Managed Agents, apart from self-hosted Managed Agents under Legacy ZDR.

*Eligibility.* No Managed Agents sub-feature is HIPAA eligible, and GitHub access falls under that rule. The data handling terms name `/v1/agents`, `/v1/sessions` and `/v1/environments` as the applicable endpoints, which hold this service's agent definition, its sessions and its environment.